**Q: I'm setting up the road trip planner from anthropics/claude-quickstarts, and `./agents/setup.sh` dies with a 404 on `/v1/environments`. Did I mistype something?**

A typo is not the cause that the quickstart documents. In the road trip planner (`managed-agents/roadtrip-planner`), a 404 from `./agents/setup.sh` on `/v1/environments` or on `/v1/vaults` means your organization is not enrolled in Claude Managed Agents. The setup script provisions an environment and a vault (the store for the two vendor API credentials), and those calls need an org with Managed Agents access. You have two ways forward: request access for the org you are using, or switch to an org that already has it. After that, run `./agents/setup.sh` again.